**Where the exact wording of a standard goes**

A standard's wording is written for adults, so Anthropic's `k12-check-for-understanding` skill has the items express its idea in students' words while the teacher gets the original text. That original text is the verbatim statement retrieved in the skill's Step 2, given with its code and with no paraphrase allowed. Its place is the `Standard` row, which opens the meta block, the six labeled rows that describe the math check. The rule appears in `references/math.md` in the `k12-teacher-skills` GitHub repository.